To carry decisions and constraints forward into later work on a repository, a user in Claude can explicitly save a note and can recall what was saved earlier. A newly saved note might not come back through normal recall until it has been through workspace review, and the user's workspace plan affects the memory features. The Graphify plugin provides this capability under the name repository memory.